Two RBAC (role-based access control) Groups may share a name, because uniqueness is not enforced on group names. This matters when reading groups with the Anthropic Terraform provider (public beta), since a name alone may match more than one entry. In the `anthropic_beta_rbac_groups` data source, each entry of `items` gives the group's name in the String attribute `name` and the group's ID in a separate String attribute, `id`.